While tidying an inventory agent's history code, a developer notices blocks with no readable text in Claude's replies. He writes a filter that strips them out before sending stock lookup results back.

The filter should go. Those are thinking blocks from the Claude Messages API, and one with hidden text looks like this:

```json
{
  "type": "thinking",
  "thinking": "",
  "signature": "EosnCkYICxIMMb3LzNrMu..."
}
```

The `thinking` string is empty because the text is hidden by default. The `signature` is an encrypted copy of the full thinking, which Claude can pick up in a later turn.

Thinking blocks should return to the API exactly as they arrived, and that includes the empty ones. For this agent they are mandatory, because a request that returns tool results must carry them. Appending the response's whole `content` as the assistant message keeps every block intact.